**When does Zoom tell me a cloud recording is actually downloadable?**

Listen for `recording.completed`. The WebSockets event reference in the Zoom plugin, a partner-built Claude plugin in Anthropic's knowledge-work-plugins GitHub repository, says this event is triggered when a cloud recording has been processed and is ready for download. It is easy to confuse with `recording.stopped`, which the same reference describes as firing when cloud recording stops, whether paused or ended. The reference ties readiness for download to `recording.completed`, so a service that fetches recording files should hang that work on this event. The event name arrives in the `event` field of the WebSocket message.